**Where is the actual content, and where's the older history?**

*So I listed our Artifacts and each one has a `versions` array, but it's just IDs, dates and titles. Also, one dashboard has been republished dozens of times and I see nowhere near that many entries.*

Both are expected. In the Claude Compliance API, `GET /v1/compliance/apps/code/artifacts` returns version metadata only: `id`, `created_at` and `name`. The array covers up to roughly 20 of the most recently published versions, and older versions are not retained.

Fetch a version's content with a second call, using the Artifact's `id` and the version's `id`:

```
GET /v1/compliance/apps/code/artifacts/{artifact_id}/versions/{version_id}
```

Claude Docs and Claude Sheets are the exception. Their `versions` array is empty, and their content comes from `GET /v1/compliance/apps/code/artifacts/{artifact_id}/content?multi_file_format=zip`.